# Configuration note: one Ruby client, two retry policies

An application has an interactive endpoint that should report failure right away and a nightly job that can afford to keep trying. The Anthropic Ruby SDK supports both from a single client, because `max_retries` can be set at two levels.

```ruby
anthropic = Anthropic::Client.new(max_retries: 0)

begin
  anthropic.messages.create(
    max_tokens: 1024,
    messages: [{role: "user", content: "Summarize today's orders"}],
    model: :"claude-opus-5-6",
    request_options: {max_retries: 5}
  )
rescue Anthropic::Errors::APIConnectionError => e
  warn e.cause
end
```

| Where it is set | Reach | Value here |
|---|---|---|
| Nowhere | SDK default | 2 retries, three attempts in all |
| `Anthropic::Client.new` | All requests from the client | `0`, retries off |
| `request_options` | That one call | `5` |

Interactive calls omit `request_options` and inherit the zero. The nightly call shown above gets its own allowance of five.

That allowance applies to the failures that the SDK regards as retryable: connection errors, timeouts, 408 Request Timeout, 409 Conflict, 429 Too Many Requests and 5xx server errors. A response can overrule its own status by sending `x-should-retry` as `true` or `false`.

Spacing between attempts follows the `retry-after` header if one is present. Without it, the SDK falls back on a short exponential backoff.

The `rescue` clause handles a call that ends in a connection failure. It catches timeouts as well, since `APITimeoutError` inherits from `Anthropic::Errors::APIConnectionError`. On both classes, `cause` holds the underlying exception, which explains why the connection failed or timed out.